**A limit on confirmed eligibility for Claude Opus 5.6**

Being found eligible to run Claude Opus 5.6 under a Legacy ZDR (legacy zero data retention) arrangement doesn't necessarily reach every request that an organization sends to the model. One category may sit outside that eligibility and has separate Legacy ZDR rules to consult. The category consists of requests made under the Cyber Verification Program.